More than 5 million agents in one month is the headline outcome of Anthropic's case study "How Atlassian builds AI agents teams can trust with Claude and Google Cloud." The count covers AI agents executed inside the business workflows of Atlassian's customers, and it is described as still rising because customers keep placing agents in more workflow loops. Claude's part, as the case study states it, is the most complex of those agent experiences.